**Q: Our template has big yellow boxes with instructions in them. I figure you swap the instructions for the real numbers and leave the box, since it's part of the design. Does Anthropic's pitch-deck skill agree?**

It does not. The pitch-deck skill in Anthropic's financial-services repository lists this as Anti-Pattern 1, populating data into placeholder boxes: the guidance text in a yellow, orange or similarly colored instruction box gets replaced with actual data while the box stays. The colored box is itself the placeholder and only tells you what content goes there. Finished output should be formatted differently, typically as dark text on a white or light background or as properly styled shapes. The skill's recognition test is a populated slide showing large colored rectangles filled with data text.